Omar builds internal plugins for Claude Code. Two things slowed him down: he quit and relaunched Claude Code whenever a plugin change was waiting to take effect, and his plugin lived in one folder of a large shared repository, so he kept a copy in a repository of its own.

Claude Code 2.1.69 (March 5, 2026) addressed both. It added a command that activates pending plugin changes without restarting:

```
/reload-plugins
```

Omar runs it in the session he already has open, and the waiting changes become active.

For the repository problem, the release added the plugin source type `git-subdir`, which points to a subdirectory within a git repo. With that source type, his plugin can stay in its folder inside the shared repository, and the separate copy is no longer needed.